**We've shipped real-time apps before, but not on Zoom. How does the Zoom plugin's runbook suggest managing participant and stream state with the Video SDK on the web?**

It gives three rules. The "Video SDK Web 5-Minute Preflight Runbook", part of the Zoom plugin for Claude in Anthropic's knowledge-work-plugins repository, says first to keep participant state keyed by user/session IDs. Second, the app should reconcile subscribe and unsubscribe transitions for all three stream types: video, audio and share. Third, reconnect events and device-change events should be treated as "first-class state transitions," so the app's state handling accounts for them directly. These checks make up the runbook's fourth step, which covers event and state handling.